LibreOffice may render a PowerPoint file differently, so a slide that passes visual validation there can still have issues when opened in Microsoft PowerPoint. Because LibreOffice is the tool used for validation, the user should check the finished deck in PowerPoint before distributing it. Recommending that review is the last item on the Final Quality Checklist of the pitch-deck skill, which belongs to the Pitch Agent plugin in Anthropic's anthropics/financial-services repository.